# Prompt or Parameter? Adjusting the Working Style of Claude Opus 5.6

When output from Claude Opus 5.6 differs from what Claude Opus 5.5 produced, decide first whether the fix belongs in the prompt or in the effort setting.

**The model reads many more documents than expected.** Given search or document tools, Claude Opus 5.6 might read more than Claude Opus 5.5, and sometimes more than the task needs. If that raises your costs, use the prompt to keep its research focused. If costs are unaffected, no change is called for.

**Answers are shorter.** Claude Opus 5.6 writes more concisely than Claude Opus 5.5. In rare cases it is too terse for detailed work such as legal review. For that work, ask for full detail in the prompt.

**Tool calls begin before any plan appears.** In agentic coding, Claude Opus 5.6 might start calling tools before it says what it intends to do. If users need the plan first, ask for progress updates in the prompt.

**The amount of thinking seems different.** This one concerns effort. Both models have the same five effort levels, but a given level doesn't mean the same amount of thinking on each. Start at `medium`, the default on both models, and test several levels on your own tasks.

**Where to apply a prompt change.** Use new conversations. When a thinking block is sent back, the API verifies that the system prompt, tools, and messages ahead of it haven't changed, and Claude Opus 5.6 returns a "bound to a different conversation" 400 error by default if they have. Two subtler edits can fail the same check: leaving an empty thinking block out of the history, and a change in an MCP server's tool list.